**The cache marker moves while the system messages stay**

An upstream model provider may accept `role: "system"` entries inside `messages` yet refuse the prompt caching marker on one of them. Claude Code handles that narrower rejection without giving up the system messages. It sends one retry through the LLM gateway in which the marker sits on the final non-system entry of `messages`, and it keeps using that position for subsequent requests until the program exits. The marker in question is `cache_control`.